# The spans in a Claude Agent SDK trace

A span is a timed unit of work in an OpenTelemetry trace. When telemetry and a trace exporter are enabled and `CLAUDE_CODE_ENHANCED_TELEMETRY_BETA=1` is set, the Claude Code CLI that the Agent SDK runs turns every step of the agent loop into a span that a tracing backend can display. Tracing is a beta feature, so the names and attributes described here may change from one release to the next.

The outermost span of a turn is `claude_code.interaction`. It opens when a prompt is received and covers the work up to the response. Three kinds of span are its children.

The first, `claude_code.llm_request`, surrounds one call to the Claude API. Its attributes record the model name, the latency and the token counts.

The second, `claude_code.tool`, surrounds one tool invocation and has two child spans of its own. `claude_code.tool.blocked_on_user` covers the wait for permission, and `claude_code.tool.execution` covers the tool actually running. The split lets a reader tell a slow tool from a long permission wait.

The third, `claude_code.hook`, surrounds the hooks that run for one of the logged hook events, for example `PreToolUse`. Unlike the others, it does not appear with the enhanced telemetry flag alone. It needs detailed beta tracing, which means setting both `ENABLE_BETA_TRACING_DETAILED=1` and `BETA_TRACING_ENDPOINT`. That pair has a side effect worth checking before a rollout: it also changes where logs and traces are sent.